**Which log to open for which problem**

Troubleshooting Claude Desktop on third-party (3P) starts with picking the right file in its logs directory. For MCP connection events, read `mcp.log` or `mcp-server-<name>.log`. Activity in the sandbox VM goes to `cowork_vm_node.log`. A question about an SSH connection leads to `ssh.log`, while renderer events end up in `claude.ai-web.log`. Configuration-validation events are written, together with application events, to `main.log`.